Reusing the sign-in that Claude Desktop already has for its bootstrap configuration to fetch a plugin marketplace became possible on third-party (3P) deployments on 2026-08-25. The condition is that it is a `url` marketplace hosted on the bootstrap server's own origin. It uses `credentialKind: "inferenceCredential"`. This was a v1.37937.0 change to `allowedPluginMarketplaces`, which was a beta setting at the time.